# Retiring beta headers when the target is Claude Opus 5.6

A beta header is a flag that a Messages API request sends to opt in to a beta feature. Several headers sent for older Opus models are unnecessary on Claude Opus 5.6, and the cleanup depends on the model the code was written for.

| Written for | Delete | Replace |
|---|---|---|
| Claude Opus 4.1 | `interleaved-thinking-2025-05-14`, `token-efficient-tools-2025-02-19`, `output-128k-2025-02-19` | `fine-grained-tool-streaming-2025-05-14` |
| Claude Opus 4.5 | `interleaved-thinking-2025-05-14`, `effort-2025-11-24` | `fine-grained-tool-streaming-2025-05-14` |
| Claude Opus 4.6 or Claude Opus 4.7 | Any header sent to get the 1M token context window | Nothing listed |

The two oldest rows overlap. Both lose the interleaved thinking header. The effort header is specific to Claude Opus 4.5 code, whereas the token-efficient tools header and the 128k output header are specific to Claude Opus 4.1 code.

Fine-grained tool streaming is the one entry that moves instead of disappearing. The request-wide header gives way to a setting, `eager_input_streaming: true`, placed on every user-defined tool that needs fine-grained streaming.

The last row has a simple reason behind it: Claude Opus 5.6 serves the whole of its 1M token context window with no beta header at all.

One step follows the deletions for applications leaving Claude Opus 4.5 or Claude Opus 4.1. Look at each request again and ask whether it still depends on any beta feature. If the answer is no, send it with the SDK's standard Messages method. The condition is checked per request, so two calls in the same codebase can give different answers.